**Layers of the Zoom Meeting SDK React Native integration**

The Zoom plugin for Claude, a partner-built plugin in the anthropics/knowledge-work-plugins repository, describes the React Native integration of the Zoom Meeting SDK as a chain of five layers. The React UI comes first and leads to `ZoomSDKProvider`. Next is the JS wrapper, `ZoomSDK.ts`, followed by the native bridge, `RNZoomSDK`. The chain ends at the platform SDK, which is MobileRTC on iOS and ZoomSDK on Android.